Per-level misconception notes and the sensemaking conflict prompt are required parts of science lessons built by Anthropic's `k12-lesson-differentiation` skill. The notes state common science misconceptions at each level, a teacher conferring move, and a signal for small group. They appear as an inline callout within each tiered activity block, at most 2 sentences per level. The sensemaking conflict prompt explicitly surfaces the tension between a student's prior conception and an observation, and it is embedded in the Investigation or the CER (claim, evidence, reasoning) task.